**Prompt suggestions in the Claude Code VS Code extension distract me. Can I get rid of them?**

Yes. The setting to look for is `claudeCode.promptSuggestions`, which turns prompt suggestions off. It was added in Claude Code 2.1.326 on November 16, 2026, as a VS Code item, so it is a setting of the extension and you change it in VS Code's settings. Search for the exact name, `claudeCode.promptSuggestions`, including the `claudeCode.` prefix. If the setting doesn't appear, your extension may predate that release, and updating to 2.1.326 or later should make it available.